A task budget on the Claude API (beta, streaming required, not on every current model) is a token budget that the model sees and paces itself against. Size it by starting from the 99th percentile of per-task token spend measured without a budget, then testing up or down. Measured on coding, pass rate fell a few points as the budget tightened, while cost per task fell by a much larger share. The price in pass rate grows as the budget gets tighter.